**Q: My understanding is that once I press Stop in the Chat SDK × Managed Agents quickstart, whatever the analyst was going to say is gone for good. Correct?**

A: No, the replies survive. After Stop, the research turn continues on the server, and the bridge (the server code relaying agent messages to the browser) discards that abandoned turn's replies rather than posting them into your new request. They are only missing from the live chat. The Managed Agents session's event log, its durable record of the conversation, keeps them. Wait until the turn finishes, then pick the chat again from the sidebar. The quickstart, found at `managed-agents/chat-sdk` in `anthropics/claude-quickstarts`, replays everything from the log, including the replies that had nowhere to go.